Mei signs in at her terminal to apply Terraform for a comic-lettering tool, then finds the new resources in the organization's default workspace when she expected them in "studio".

A login used with the Anthropic Terraform provider acts in the workspace picked at sign-in. When none was picked, it acts in the organization's default workspace. To work in "studio", Mei needs a login for which she picked that workspace. Adding the workspace's ID as `workspace_id` in the provider block then makes the provider stop with an error whenever the login acts somewhere else.

Her colleague's case differs: his login's only OAuth scope is `org:admin`. That login isn't tied to any workspace. Like an Admin API key, it is an organization-level credential, so his provider block sets `organization_id` and can't set `workspace_id`.